A maker of field-service scheduling software sells to customers who each run on a different cloud. The developer has built around how Claude retains past reasoning and caches it, and asks whether the feature is production-ready everywhere the product ships.

Thinking context and caching, which covers the thinking blocks each model keeps, their use of the context window and their effect on the prompt cache, has stable status on all of these platforms:

- Claude API
- Amazon Bedrock, including bedrock-runtime
- Claude Platform on AWS
- Claude Models on Google Cloud, both Anthropic managed and Google managed
- Microsoft Foundry

The feature is eligible for ZDR, with restrictions that apply to Covered Models. Behavior still differs by model: Claude Haiku 5.5 keeps thinking from all earlier turns by default, and Claude Haiku 4.5 keeps only the turn in progress.